**`inferenceProvider` = `anthropicGoogleCloud` and the other always-required keys**

`anthropicGoogleCloud` is the `inferenceProvider` value that selects Claude Models on Google Cloud (Anthropic managed), the Claude API operated by Anthropic and billed through Google Cloud, in a hand-written Claude Desktop on 3P configuration. Every authentication method needs it along with three more keys:

| Key | Value |
| - | - |
| `inferenceAnthropicGoogleCloudProjectId` | Project ID or number; the number if the ID contains a colon |
| `inferenceAnthropicGoogleCloudWorkspaceId` | The ID starting with `wrkspc_` |
| `inferenceCredentialKind` | The authentication method's value |

Depending on the method, further keys are added to these four.